**I'm new to writing nonconformances. If Claude can't find the requirement a part violates, what is it supposed to do? And why would it list places where we have no suspect parts?**

Under the `inspection-to-capa` skill in the Claude for Manufacturing plugin, Claude is told to block. The nonconformance report (NCR) is written against a cited requirement, with quantity and location, and a requirement that cannot be found is never invented. The chain stops at step 2, which the skill treats as a complete and honest outcome.

Locations with no suspect parts appear on purpose. All five containment locations are addressed, including those with a zero quantity, because a reader takes an omitted location to mean "none there" rather than "not checked."